The boolean `pause_after_compaction` splits a compacting request at the summary. Threshold compaction, the beta Claude Messages API feature enabled by the `compact_20260112` edit, summarizes older context and by default continues the response. With this option set to `true`, the API pauses once the summary step is done, and the application can add content blocks before the response continues, such as preserved recent messages or instruction-oriented messages. The default is `false`.

```json
{"type": "compact_20260112", "pause_after_compaction": true}
```